**PHP: I pushed the assistant message back into the Claude tool runner to skip a `send_email` call, and the email went out anyway. Bug?**

That's the expected behavior. In the PHP tool runner (beta), pushing only the assistant turn leaves the tools to execute. To take over the turn, meaning you answer the calls yourself instead of letting the runner execute them, push your results along with it:

```php
$runner->pushMessages(
    ['role' => 'assistant', 'content' => $message->content],
    ['role' => 'user', 'content' => $toolResults]
);
```

This blocks the function provided `$toolResults` holds a `tool_result` for every call in the message. Keep a limit on the number of turns. If every email needs a person's approval, consider a manual loop, the recommended choice for human-in-the-loop approval.